**Q: We had a rough time with one supplier, and I want to suggest that others in our MCP group avoid them. Is that allowed?**

That is the kind of discussion the Model Context Protocol (MCP) Antitrust Policy forbids. In Project Meetings, meaning project-related or sponsored meetings, conference calls and other forums, participants must not, in fact or appearance, discuss or exchange information on matters relating to actual or potential individual suppliers that might exclude them from any market or influence how firms conduct business toward them. Urging others to avoid a supplier might do either. A parallel rule protects customers: matters relating to actual or potential customers are prohibited when they might influence firms' business conduct toward those customers. The wording is "might have the effect", so a possible effect is enough.